For end-to-end testing workflows, Claude can draw on test assertion tools, and it can also inspect network requests, retrieve console messages and manage browser tabs. These four features come from a single browser automation server that Microsoft makes. The server is Playwright MCP, and its Claude marketplace listing names them alongside its other capabilities, such as navigating to URLs and taking screenshots.